**What is the `default` folder under `transcripts/flagged/`?**

*We have no workspace called "default," yet one of our Safety Cases points to a Transcript in that folder. Its `workspace_id` is `null` too. Corrupt file?*

The file is fine. In Enterprise Frontier Safeguards (beta), those two values appear together when the messages in a Safety Case name no workspace: `workspace_id` is `null`, and the Transcript (the readable copy of a message) sits in a folder named `default`.

When the messages do name a workspace, the file identifies it in two different forms. `workspace_id` holds the ID that starts with `wrkspc_`. The folder inside `transcripts[].object_key` is the workspace's UUID instead, as in `transcripts/flagged/4da8b33b-8235-3151-ffb5-1e5cc2230505/...`. The two strings won't match, so read each Transcript's location from `object_key`.